**The data-only tool result**

A data-only tool result is a `tool_result` block that contains the tool's output and none of the application's instructions. On the Claude API it is the fix when Claude flags tool results as prompt injection, which shows up as refusing to act on a result or asking the user to confirm instructions from it. The fix has two halves: keep the result to just the data, and move the instructions out. They can go in a `user` turn after the `tool_result` block or, on supported models, in a mid-conversation system message.